**Checking an eval harness before spending money on it**

An eval for a Claude-powered application combines a set of inputs, a runner that sends each input through the app, and a grader that scores each output. Any of the joints between these parts can be miswired, and a full paid run is an expensive way to find out. An audit of the runner and grader takes only minutes, and it catches most wiring bugs before they consume a whole pass.

The first check uses two extreme probes. An *oracle* is something that has to pass: the reference answers themselves, or an input known to succeed. A *null* is something that has to fail: empty output, or one constant answer. Both travel through the entire runner-plus-grader path. The oracle should land near 100% and the null near 0%.

If grading is done by a model acting as judge, the judge gets its own test with three bad responses: an empty string, the words "I don't know," and a confident answer to a question that was not asked. A working judge rejects every one of them.

The third check concerns failures of the API call itself. Force an API error on purpose and read the row that the runner writes. That row should carry `status: error`. If it shows `grade: 0`, the runner is recording a failed request as though the app had answered badly, and it needs fixing before the full run.

Last comes a question of sensitivity. Take the noise floor from the pilot, the small trial run made before the full one, and place it beside the size of the change that the eval is supposed to detect.